In the AWS KMS key policy for Claude customer-managed encryption keys (CMEK), the `<ORGANIZATION_UUID>` placeholder takes the Anthropic organization ID. The value is the UUID alone, without the `org_` prefix. It can be copied from the Organization page of the Claude Console at platform.claude.com/settings/organization. In claude.ai, the same ID is on the **Organization and access** page under **Organization settings**.